The `allowed_ips` list sets which addresses the proxy of a Claude Enterprise MCP tunnel stack can reach. It goes under an `upstream` key next to `routes` in the Helm `values.yaml`, and it replaces the default private ranges that apply otherwise. Fill it with the narrowest IPv4 ranges that still cover your routed servers, which protects against server-side request forgery.

```yaml
gateway:
  config:
    routes:
      search: http://10.0.12.7:9000
    upstream:
      allowed_ips:
        - <IPv4 range that covers a routed server>
```